**Unable to buy a gift on Claude? Your account is not the cause**

When a person finds that they cannot buy a Claude plan for someone else, troubleshooting their own account will not help. Nothing on the user's end needs fixing. The reason is that purchasing of Claude gift subscriptions is currently unavailable across all accounts, so the block is general and unrelated to anything the individual user did.